`target_type` is an optional query parameter of List Plugin Shares in the Claude Plugins API, available to Claude Enterprise organizations. It restricts the results to shares with one kind of target. The three values are `organization` (every member), `rbac_group` (one RBAC Group) and `organization_member` (one member). This request returns only shares given to RBAC Groups:

```bash
curl "https://api.anthropic.com/v1/organizations/plugins/$PLUGIN_ID/shares?target_type=rbac_group" \
    -H 'anthropic-version: 2026-10-21' \
    -H "Authorization: Bearer $ANTHROPIC_API_KEY"
```